To avoid producing a correlation that nobody can trust, a skill that is asked to correlate data whose timestamps are bare and whose timezone was never declared is instructed to refuse and to report the alignment gap. The refusal happens downstream, when the correlation is requested, and setup itself still completes with the zone missing. Data with bare timestamps is called "naive" in the Claude for Manufacturing plugin, and the refusal rests on the plugin's shared file `absent-is-not-zero.md`.